The Flume plugin for Claude includes ways to keep results and to contact the Flume team. Users can save products and instant quotes to Flume projects. They can also send pricing requests and messages to Flume's sales team. Both abilities appear in the plugin's claude.com marketplace listing, alongside its features for finding and pricing tile and vinyl flooring for projects in the US.